**Client-side retry for refusals on Claude Platform**

Client-side retry is one way to handle a refused request on Claude Platform. A refusal is a request that a model declines to answer. The pattern runs in the developer's own code and has three parts: detect the refusal, send the request to a second model, and keep the conversation on that second model afterward. The third part means that later turns continue with the model that took over the refused request.